**Q: We finished migrating from Claude Team to Enterprise, and a few colleagues show "No seat assigned" and can't get in. Will that sort itself out if we wait?**

Waiting won't fix it; an admin has to step in. During a Team to Enterprise migration, some users may end up marked "No seat assigned" because they weren't mapped to a seat tier automatically. Anyone without a seat has no access to Claude until an admin corrects the assignment. After cutover, admins should check that every user has the right seat, not only the people who have complained, and give particular attention to the members who use Claude the most.